**The auto mode classifier as a second gate**

The classifier in Claude Code's auto mode, which blocks tool calls it judges irreversible, destructive, or aimed outside your environment, is a second gate. It runs after the permissions system, not before it. If you need Claude's matching calls blocked before the classifier even runs, put `permissions.deny` rules in managed settings, the organization-wide settings scope.